**Q: I've shipped plenty of API clients. Does the `claude-api` skill go past hello-world for Managed Agents, say dropped streams and interrupts?**

It does. For Claude Managed Agents (beta), Anthropic's hosted surface for stateful agents, the `claude-api` Agent Skill documents the basics: creating persistent agents, starting sessions, streaming events and handling tool confirmations.

Its client patterns cover the harder cases:

- lossless stream reconnect
- the `processed_at` gate, which distinguishes queued from processed
- interrupt handling
- file-mount pitfalls
- credential handling

Deployment constraints are included as well. The skill describes which platforms support Managed Agents, and on platforms that don't, it presents the Messages API with tool use as the alternative.